Halfway through publishing a translation plugin from a train, a localization engineer loses the connection. Two requests got no answer: one that uploaded a new version and one that made a version the one members receive. She wonders which she can simply send again.

The Plugins API for Claude Enterprise organizations treats them differently. After a `500`, a `503` or a lost response, these requests are safe to repeat: reading, validating, changing the served version, and setting an installation setting or a marketplace default. The served-version change can go out again.

The upload might already have been stored, so it should not be resent blindly. Reading is safe, and `GET /v1/organizations/plugins/{plugin_id}/versions` shows the version history.

A `503` is usually temporary. The client retries it with backoff, up to a limit of its own choosing, and only when the request is safe to repeat.